**Q: Which agency and which law stand behind a Certificate of Confidentiality, according to the clinical-trial-protocol skill's FDA protocol template?**

A: FDA-Clinical-Protocol-Template.md, an asset in Anthropic's anthropics/healthcare GitHub repository, states in Section 10.1.3 that authorization for a Certificate of Confidentiality (CoC) comes from the National Institutes of Health (NIH). The legal basis it cites is section 301(d) of the Public Health Service Act (42 U.S.C. 241(d)), which gives the Secretary of Health and Human Services the authority to protect the privacy of study participants. A CoC shields researchers and institutions from being forced to give identifying information on participants to federal, state or local authorities. For more details, the template points to the NIH Certificate of Confidentiality Kiosk.